The workspace key is Claude Platform's legacy type of Developer API key, produced when **Linked account** is set to **Not linked**. It acts as no one, so the departure of the people who set it up leaves it working. Personal and service account keys differ because they are tied to an identity and do not outlive their owners. Moving an integration off a workspace key improves both security and observability, and new integrations should use a personal or service account key.